**Q: Claude has started interviewing me about my research. Should I be writing careful, polished paragraphs? It feels like this could take all afternoon.**

There is no need to polish. The Claude Academy course AI Fluency for Scientists (beta) tells learners to keep it quick, and rough answers are fine. Take Claude's questions one at a time, and either type or speak your replies. The course's interview prompt also caps the interview at ten questions.

One constraint does apply to every answer: stay within your sharing rules, meaning the rules you set for what data you are comfortable giving an AI. If a full answer would include something those rules exclude, leave that part out.